After running a tool, the agent code has to tell Claude which request the output answers. The Claude Cookbook tool evaluation notebook, published September 10, 2025 for `claude-sonnet-4-6` and the `anthropic` Python SDK, picks out the first response block whose `type` is `"tool_use"` with `next(...)` and passes that block's `id` into a helper that builds a user-role message:

```python
def _prepare_tool_result(tool_use_id, tool_result):
    return {
        "role": "user",
        "content": [
            {"type": "tool_result", "tool_use_id": tool_use_id, "content": tool_result}
        ],
    }

messages.append(_prepare_tool_result(tool_use.id, tool_response))
```

The block inside that message has the type `tool_result`.